A scientist who has roughly 3 hours and wants a structured way to become fluent in working with AI can find that on Claude Academy. The program is split into 40 lessons and is still in beta. Learners should not expect a credential at the end, because no completion badge is awarded. The course is called AI Fluency for Scientists (beta).